Mei maintains a desktop tool that tracks model training jobs on a Model Context Protocol (MCP) server, and she would like the server to tell her when something changes so that she can stop asking repeatedly. MCP Tasks, the extension for long-running operations, includes a push option. A server can send status updates through `notifications/tasks`, and a client opts into them through the `subscriptions/listen` mechanism.

Each notification carries the full task state. When one arrives, Mei's tool can update its display directly from the notification and skip the follow-up `tasks/get` call. Two conditions apply. The server has to support these notifications, since polling with `tasks/get` is the default, and the Tasks extension itself needs explicit opt-in from both the client and the server.